**Why a request with searches costs more than its tokens**

A developer estimating costs for a Messages API request in which Claude looks things up online needs to count two things: the tokens and the searches. The second item is separate from the first, because every search is billed in addition to token charges. Saving tokens, for example through dynamic filtering of results, addresses the token part of the bill. The per-search charge comes from the web search tool, `web_search`.